Where can a Team-plan admin see Claude Code usage by members who sign in with their subscription? The Claude Code Analytics API omits that activity, and the Admin API it belongs to isn't available to organizations on the claude.ai Team plan. The Claude Enterprise Analytics API is limited to Enterprise customers. One option that does fit is the Analytics dashboard in claude.ai, which both Team and Enterprise organizations can use for subscription-based Claude Code usage.